When a search for "Claude Code" in the editor's extension search doesn't list the Claude Code extension, you can still install it from a file. Go to Open VSX (https://open-vsx.org/extension/Anthropic/claude-code) and download the `.vsix` file that matches your platform. Back in the editor, open the Command Palette and run the command that installs such a file, **Extensions: Install from VSIX**.